**Q: I assumed Zoom Whiteboard for Claude has a single "create" tool. Is that correct?**

It has five. The Claude marketplace listing for Zoom Whiteboard for Claude, the plugin for creating and managing Zoom whiteboards from Claude, shows these creation tools:

```
create_a_whiteboard
create_a_whiteboard_by_script
create_a_whiteboard_for_brainstorming
create_a_whiteboard_for_meeting_summary
create_a_whiteboard_for_strategy_analysis
```

The first carries the plain name with no qualifier. The second has "by_script" in its name, marking creation from a script. The remaining three are named for particular purposes: brainstorming, a meeting summary and strategy analysis. Together the five make up the largest group among the plugin's 16 listed tools.